Quitting Claude Code is not a way to cancel a long job that a remote MCP (Model Context Protocol) server is running. If you leave without putting the session in the background, that job, known as an MCP task, goes on running on the remote server. When the work is unwanted, open `/tasks` and stop it ahead of your exit. When you still need the outcome, come back later by resuming that same session.